**Where in the list should the refusal-fallback middleware sit?**

*I have a middleware that annotates outgoing requests, and I want it applied to the fallback attempt as well. Does position matter, or does the resend start from the top of the chain?*

Position matters, because the resend does not start from the top. The Anthropic SDK's refusal-fallback middleware resends a request declined with `stop_reason: "refusal"` to a fallback model, and that second request passes through only the middleware registered after the refusal-fallback middleware. Anything registered before it doesn't run again for the fallback request. Register refusal-fallback first and your annotating middleware second, and the annotation code runs on both the original request and the resend. This differs from the SDK's automatic retries, which pass through every middleware again.